**Before I clean up our Claude Platform OAuth setup, which of my actions could cut customers off silently?**

Four endings of a Linked billing (beta) connection send the customer no email:

- An Admin of your organization unlinks the customer in the Console.
- Your back end uses a refresh token again more than 30 seconds after it was first used.
- You take the test user who approved the connection off your app's **Test users** list.
- You delete the app, which ends all of its connections at once.

One more case is quiet but leaves the link in place. When a customer approves your app again with other scopes, a new connection replaces the old one, the customer remains linked, and no email goes out.